A busy deputy general counsel at an insurer is recording that a claimant withdrew a suit. Asked what went right and what was misjudged, she has nothing to add and moves on. She wonders whether Claude will fill that space with plausible reflections of its own. Under the matter-close skill in the litigation-legal plugin of Anthropic's claude-for-legal repository, Claude is told not to. The skill does not summarize lessons the user didn't say, and its rule reads: "If the user skips the lessons section, leave it empty rather than invent."

The lessons section is normally two or three sentences of honest retrospective in the final `history.md` entry, which the skill calls the part future counsel will reread. In her close entry, the **Lessons:** field is left blank.